The deployment robot at a bike-share company sets up workspaces for a rider-support assistant, and the team lead wants a guarantee that it can never send a prompt to a model. Claude Platform on AWS controls access through AWS IAM, where each API route maps to an action in the `aws-external-anthropic` namespace. Giving the CI/CD role a policy that allows only five actions settles the matter: `aws-external-anthropic:CreateWorkspace`, `aws-external-anthropic:GetWorkspace`, `aws-external-anthropic:ListWorkspaces`, `aws-external-anthropic:UpdateWorkspace` and `aws-external-anthropic:ArchiveWorkspace`. The statement uses `Resource: "*"`, since creating and listing workspaces are account-scoped operations. None of the five is an inference permission. Model calls are authorized by other actions, `CreateInference` for `POST /v1/messages` and `CreateBatchInference` for `POST /v1/messages/batches`, and this policy allows neither.